**The two shapes of model-switch findings**

A model switch in a preserved-thinking conversation on the Claude API yields findings in two shapes. In the first, the conversation is routed to a model that cannot read its `thinking` blocks, as when Claude Fable 5.1 blocks go to an older model, and `model_binding_mismatch` entries appear. That is a routing decision. In the second, the switch triggers an edit to earlier content, such as stripped thinking blocks or a re-rendered system prompt that persists. Only this second shape is a bug in the harness.